**The Connect workload wizard for EKS**

**Connect workload** is a button on the Workload identity page of the Claude Console (`platform.claude.com/keys/workload-identity`). For an Amazon EKS workload, click it and select the **AWS** tile. The wizard then sets up Workload Identity Federation, which lets the pod exchange its identity token for Claude API access. It registers the federation issuer, creates a service account and creates a federation rule. The values entered in the wizard are the same ones you would send to the Admin API.